Office files received from a counterparty count as untrusted input, so the advice is to convert them inside a container, on a machine where exposure to a malformed file is acceptable, or to text beforehand using a trusted tool. The warning applies when building a wiki from one's own documents in place of the example filings. PDFs, Word, Excel, PowerPoint and email become text through `kw.normalize_any`, and the build reads a folder of provenance-stamped `.txt` files named by `COOKBOOK_DOCS`. Both belong to the knowledge-wiki quickstart in anthropics/claude-quickstarts.